**Q: After I upload brand assets to Claude Design, what do I get back? Just colors and fonts?**

You typically get more than that. Once you upload assets in standalone Claude Design at claude.ai/design, Claude generates a design system for your organization that usually has four parts. The color palette holds the primary, secondary, and accent colors extracted from your assets. Typography covers font families, sizes, and weights. Components are buttons, cards, navigation elements, and other reusable UI patterns. Layout patterns include spacing, grid systems, and page structures. Design systems are in beta on Pro, Max, Team, and Enterprise plans.